# Three practices Atlassian uses to keep up with AI change

Sherif Mansour, Head of AI at Atlassian, plans on a short horizon. "A long-term roadmap in the world of AI is probably no more than three months these days," he said in Anthropic's case study of the company. "What's most important for all organizations is how do you have your teams empowered with a set of tools to respond to change quickly." The case study describes three Atlassian practices that bear on this view.

**1. Route models through a gateway.** Claude runs on an internal AI platform that Atlassian built to serve models across products such as Jira and Confluence. Its core is an AI model gateway whose primary routing path is Gemini Enterprise Agent Platform (formerly Vertex AI), and it connects workloads across providers. Google Kubernetes Engine, with Google Cloud's GPUs and TPUs, supplies the scale. Mansour's principle is that "you cannot use one tool for everything," and he said that working with Google Cloud and Anthropic gives Atlassian a way to route the right workload to the right model.

**2. Let each team test and choose.** A team creating a new capability authors its own evaluations and benchmarks models on two measures, quality and cost. The best performer is the one deployed. When vendors retire models, newer ones are swapped in and no re-architecting is needed.

**3. Put coding tools in more hands.** Atlassian's engineering organization uses Claude Code heavily. A pilot then took it to non-technical teams, where designers and product managers prototyped with it, committed small code changes and built custom internal apps.